The onboarding config profile of the Claude for Manufacturing plugin states: "Never accept a credential, API key or client secret in conversation." Such values go into connector settings on the plugin side. When a user pastes one anyway, the instruction is to say plainly that it should be rotated, and to do so without repeating any part of it. The secret is referred to as "the token you pasted," never by the string itself, and that holds even inside the instruction telling the user to rotate it.